An application that calls the Claude API but keeps no record of usage may have nothing to show whether caching, an effort change or another cost lever helped, especially if usage and cost reports are out of reach. One small addition closes that gap without affecting answer quality and serves as the measurement channel for everything applied afterwards. The addition is to log `response.usage`, and it counts as a free win in its own right.